**Does Claude in Chrome have to ask me before every single click?**

It doesn't have to. You can choose to let Claude in Chrome work through a task without approving each step. Anthropic attaches a guardrail to that option: before Claude acts on a page, a separate safety check reviews the action both for risk and for instructions hidden by the site, and anything that seems off is surfaced to you. If you would prefer tighter control, switch to Permissions Mode, in which you grant Claude access one site at a time.